At a small physiotherapy practice, the manager wants patients to meet their therapists by video on their Android phones. She has two questions for the developer she hired: how both people end up in the same call, and whether the patient and the therapist have to see identical buttons.

The telehealth mobile room scenario covers both points. It is the first of five Android scenarios for the Zoom Video SDK in the `video-sdk` skill of the Zoom plugin, a partner-built Claude plugin in Anthropic's `knowledge-work-plugins` repository. In this scenario, the patient and the provider join by appointment topic, so the appointment is what brings the two of them together. The app then renders role-specific controls for mute, video and share, which means the controls on screen depend on whether the person is the patient or the provider.